**New to this tool. My product photo is sitting on my laptop, and I figured I could just point the QuickDesign CLI's `--image` flag at it. That's already supported, isn't it?**

Not according to the roadmap. The README for `@quickdesign/cli` plans local-file sources, written like `--image ./foo.jpg`, for v0.4, and that version is not marked complete the way v0.1 through v0.3 are. The planned mechanism is an automatic upload of the file to R2, the storage that also holds QuickDesign's result URLs. The README's own video example passes a hosted URL to `--image` instead of a path:

```bash
quickdesign video generate --provider seedance \
  --image https://cdn/foo.jpg --prompt "..."
```